`acceptEdits` is the Claude Agent SDK permission mode that auto-accepts file edits. While it is active, Claude's file edits and filesystem operations such as `mkdir`, `rm`, and `mv` are approved automatically when they fall inside the working directories. Some requests still aren't auto-approved: work on a path outside that scope, writes to a protected path, and removal of a path Claude Code recognizes as critical with `rm` or `rmdir`.